**With the Contentful Remote MCP App, can tool access differ from one Contentful environment to another? I assumed it could.**

Your assumption is correct. The Contentful Remote MCP App, described on the Contentful MCP plugin page in the Claude marketplace, has a feature called Per-Space MCP Permissions. Although the name mentions spaces, the feature configures which tools are exposed to AI clients on an environment-by-environment basis. Its stated purpose is scoping: access is limited to only what each team or workflow needs. Keep in mind that the app must be installed in an environment before the Remote MCP server can be used there.